The path `/anthropic/v1/messages` is where Amazon Bedrock exposes Claude's Messages API, under the offering named `bedrock-mantle`. If your integration is built on `Converse`, `InvokeModel` or an SDK client like `AnthropicBedrock`, the matching offering is `bedrock-runtime`. Both authenticate with the cloud platform's own credentials, which is also the rule for Claude Platform on AWS, Claude Models on Google Cloud and Claude in Microsoft Foundry.